Third Bridge appears as a plugin in the Claude marketplace on claude.com, where its listing carries the tagline "Expert-led enhanced insights". The plugin is aimed at financial and business analysis. Its role is to let a user incorporate critical context and insights from industry experts into that analysis while working in Claude. The listing includes an "Add to Claude" link.